The UNKNOWN rule in the Claude Code Migration Kit's RULEBOOK.md template tells an agent what to do when neither the construct mapping table nor the inventory decides a case. The agent translates to the most conservative representation the target language offers, marks the site `TODO(port):` with the open question, and keeps moving. The template sums up the principle as "UNKNOWN is an answer; a stalled batch is not."